After a failed setup, an engineer at an online bookstore is cleaning up the Argo CD deployment of a Claude Enterprise MCP tunnel that fronts the inventory system. She corrected the setup error and ran the cleanup:

```bash
kubectl delete job,sa,role,rolebinding,netpol -n mcp-tunnel \
  --field-selector metadata.name=mcp-tunnel-setup
```

One object is still there. With Argo CD, an object that stays after this command needs its `argocd.argoproj.io/hook-finalizer` finalizer removed. She can do that with `kubectl edit`, deleting that finalizer entry from the object.

Once the leftovers are gone, she starts a new sync. It may fail immediately and show the same message as the first sync. In that case the step to take is to sync once more.